The repository skill scan in Claude Managed Agents (beta) looks through a mounted GitHub repository's root `.claude/skills` directory for skills to give the agent. It runs a single time, when the session starts. Commits pushed while the session is in progress are not picked up, so loading updated skills requires starting a new session.